# Decision guide: which limit do the Compliance API's rate-limit headers describe?

Once a key authenticates, Compliance API responses carry `anthropic-ratelimit-requests-limit`, `anthropic-ratelimit-requests-remaining` and `anthropic-ratelimit-requests-reset`. They normally report the shared limit, which is 600 requests per minute for each parent organization across all `/v1/compliance/*` endpoints. Before feeding them to a throttle, check which request produced them.

**Did the response come from Activity Feed polling?** Use `anthropic-ratelimit-requests-remaining` to slow down before the shared limit is reached. Plan a scheduled poller around the aggregate rate of all keys, linked organizations and concurrent workers, and keep that total under the shared limit.

**Did it come from the Security posture endpoint?** Two limits apply there: the shared one and the endpoint's lower one. The headers show the limit that refused the request. If neither did, they show the one with fewer requests left, so a low figure may not refer to the shared budget.

**Was it a remote session list request with `order_by=updated_at`?** Remote sessions are those run in the cloud. A request in this order that passes the shared limit is also counted against a lower limit for the order. Between those two limits, the headers follow the same rule: the one that refused the request, or else the one closer to running out.

**Was it a 429 from the remote session endpoints' second request budget?** Any `anthropic-ratelimit-*` headers on that response describe the shared limit and say nothing about the exhausted budget. They can therefore show requests remaining on a refused call. The `retry-after` value is always `1`, which is only a minimum wait and not the time at which the budget resets. Wait at least that second, and switch to exponential backoff if another 429 follows.